Manatal has a plugin in the Claude marketplace, listed at claude.com/marketplace/plugins/manatal. The listing describes it as "Your AI recruiting assistant, inside Manatal" and offers an Add to Claude button. The plugin brings Manatal's recruiting data into Claude, so that candidates, jobs and the matches between them can be worked with in plain language.